**Looking up docs and handling resources from Claude**

For searching documentation, getting a page and getting an error, a Claude marketplace plugin supplies three tools, and for getting or deleting a resource it supplies two more.

```
docs_search       docs_get_page       docs_get_error
get_resource      delete_resource
```

The top row holds the documentation tools and the bottom row the resource tools. All five appear on the tool list of the ngrok plugin, which users can add to Claude from claude.com.